**I just found the Claude for Legal repo and the README is long. Where should a newcomer begin, and what do I need for Cowork?**

Begin with QUICKSTART.md. The README of anthropics/claude-for-legal sends new users to that file for an install it puts at 60 seconds, and it calls itself the full reference. For Claude Cowork, the README lists the steps under "Getting started in Cowork": install Claude Desktop, which is available at https://claude.com/download, and get access to Claude Cowork. The third step is to follow the instructions in a video that the README links directly below that list.